**Q: We have an integration calling the Compliance API. Will our keys break when our Claude Enterprise seats get converted from Standard/Premium?**

They won't. Compliance API access and all existing API keys continue to function after Anthropic migrates your organization from Standard and Premium seats to the single Claude Enterprise seat. The Compliance API does not reference seat types, so the change of seat name gives your integration nothing to trip over.

The organization itself is also unchanged, keeping its ID and UUID, with no new org created. The items that do change on migration day are the seat type labels, the seat name on billing line items and, possibly, SCIM group mapping labels, which may need updating.